An Extensions Track SEP, the proposal that creates an official Model Context Protocol extension under SEP-2133 (created 2025-01-21, Final status), has conditions to meet. Before submission it SHOULD be discussed and iterated on in a relevant working group. Before review it MUST have at least one reference implementation in an official SDK, which ensures that the extension is practical and implementable. The Core Maintainers then review it and hold final authority over its inclusion as an Official Extension.